**An Anthropic-defined tool is rejected, and it isn't computer use**

Whichever Anthropic-defined tool type a model lacks support for, the Claude API reports it with one shared message. Code or a developer debugging the 400 error can therefore treat these cases alike: the text contains `does not support tool types`, the same wording used for unsupported computer use versions. The message also supplies the way forward, because the types that the model accepts are listed after the phrase `Did you mean one of`.